The Pliant connector for Claude, which links Claude to the Pliant corporate card and spend management platform, groups its key features into six areas. They are Spending, Receipts, Transactions, Accounting, Cards, and Members and teams. The last of these, Members and teams, counts as one area covering both people and the teams they belong to.